**Q: Gradient Labs charges based on outcomes, with different tiers for harder cases. Correct?**

Correct. Gradient Labs, the company building Claude-powered customer support for financial institutions, uses an outcome-based pricing model that includes tiered pricing for more complex resolutions. A resolution here is a query handled end to end without human intervention. According to Anthropic's case study, this model aligns the company's incentives with its customers' goal of reaching higher automation rates. The case study also described the pricing as profitable and said that it enables teams to automate complex resolutions.